Shift supervisors at a bottling plant read summaries of machine alarms that a C# background worker produces with Claude. Some mornings a summary arrives late, and the developer can't tell from the logs which request was involved.

The Anthropic C# SDK supports OpenTelemetry tracing, which gives each request that it sends its own span, a record of one operation. Setup needs the latest SDK:

```bash
dotnet add package Anthropic
```

If the worker doesn't use the OpenTelemetry SDK yet, a second package installs it with a console exporter, the piece that prints spans for a first look:

```bash
dotnet add package OpenTelemetry.Exporter.Console
```

A project that already uses the OpenTelemetry SDK needs only the first command. After installing, the developer registers a tracer provider, the object that creates spans, ahead of the first call to trace. Later, an OTLP exporter pointed at the plant's observability platform replaces the console exporter.